A data engineer at a retail chain is loading Claude token figures into a warehouse. His first loader treated the reply as a plain list of rows, so it missed later batches and recorded nothing about freshness.

A 200 response from the Claude API's beta endpoint Get Token Usage By Dimension (`GET /v1/organizations/analytics/usage`) is a JSON object with four top-level fields. Here it is with the rows removed:

```json
{
  "data": [],
  "data_refreshed_at": "2026-10-01T04:02:11Z",
  "has_more": true,
  "next_page": "next_page"
}
```

`data` is the array of usage rows. `data_refreshed_at` is the timestamp of the export that served the response; data beyond it is incomplete. `has_more` says whether another page exists, and `next_page` is the cursor, which he passes as `page` with the other parameters unchanged. A cursor can expire after a data refresh, which returns HTTP 410 and means restarting from the first page.